# What a Claude plugin made with Create with Claude is

A Claude plugin is a package that holds skills, commands, and connectors together. In claude.ai and the Claude desktop app, a person can build one for their own workflow without writing any files. The feature is called Create with Claude. From the your plugins page (claude.ai/customize/plugins/yours), the user selects **Add > Create with Claude**, describes what they need, and saves the plugin that Claude produces to their account.

## Who owns it

A plugin made this way belongs to the person who created it, and it lives on that person's account. Saving it doesn't place it in Anthropic's plugin directory. The directory reads plugins from a GitHub repository, so getting listed there is a separate submission that needs the plugin's files.

## Where it works

The plugin sits on the creator's account for the organization in which it was created. That placement makes it available in three places:

* the user's chats
* Cowork
* Claude Code, where it arrives as a synced plugin

Someone who builds a plugin in a claude.ai conversation therefore has it in Cowork and in Claude Code as well.

## Who else can get it

Sharing depends on the plan. On Team and Enterprise plans, the creator can share the plugin from its page, either with specific people or with the whole organization. Reaching the whole organization is done by publishing the plugin to the organization's library. Both routes give the plugin to people inside the organization, which is different from a directory listing.